**Q: We push Claude Desktop settings to our Macs and Windows PCs on a third-party deployment. Now we have Linux machines too. Where do admin settings go there?**

On Linux they go in this file:

```
/etc/claude-desktop/managed-settings.json
```

Claude Desktop v1.17377.1 (2026-06-30) added managed configuration on Linux for third-party (3P) deployments. Managed configuration means settings that administrators provision for the app. The release specified that the file is root-owned, so provision it with root as the owner. Its contents were validated against the same schema as the macOS and Windows managed configuration sources, which means Linux did not get a separate schema. The same release was the one that first made Claude Desktop available for Debian and Ubuntu.